**What is Anthropic building with Millennium? I saw the two names mentioned together.**

On August 6, 2026, Anthropic announced that it was working with Millennium to co-develop a digital risk analyst built with Claude. Anthropic described Millennium as one of the world's largest alternative investment management firms. The project is a joint development effort between the two companies, and its product is an AI system intended to work with Millennium's risk managers on the firm's risk exposure. Anthropic published the news as an article titled "Millennium and Anthropic are building a digital risk analyst with Claude," filed under Claude Enterprise.